Each field in an MCP (Model Context Protocol) form-mode elicitation must be a string, a number, a boolean or an enum. A server building the `requestedSchema` for an `elicitation/create` request cannot make a field a nested object, and it cannot use an array unless that array is a multi-select enum. The four allowed kinds correspond to `StringSchema`, `NumberSchema`, `BooleanSchema` and `EnumSchema`, and the 2026-07-28 specification groups them under the union type `PrimitiveSchemaDefinition`.